**Keeping secrets from sandboxed Bash commands in Claude Code**

Credentials can be withheld or masked for the Bash commands Claude Code runs in its sandbox. For a credential stored in a file, `sandbox.credentials.files` blocks or masks reads of it within the sandbox. When the credential is an environment variable, `sandbox.credentials.envVars` denies or masks it. Both sit under the parent key `sandbox.credentials`, and the parent plus these two sub-keys are accepted in user, project, local and managed settings.